**One organization for both kinds of identity assertion**

A Claude organization whose users sign in through Okta lets a connector builder try both assertion types in one place. Creating it starts with an Okta org from the Integrator Free Plan, followed by domain verification and SSO setup for a Claude Team organization. Each test user needs an email address on the verified domain, and the tester signs in to Claude via SSO before any test. This arrangement is what testing identity provider-issued assertions for Enterprise Managed Auth requires, on Team or Enterprise plans.